`url` in the `inference.gateway` block gives a self-hosted Claude Managed Agents server the route of your model gateway, and its shape follows `format`. `{model}` marks where the model ID goes.

| `format` | Required shape of `url` |
| --- | --- |
| `bedrock-invoke` | `https://`, includes `{model}`, ends in `/invoke` |
| `vertex-raw-predict` | Ends in `/{model}:rawPredict` |
| `anthropic-messages` | The whole URL of the Messages route, without `{model}` |